To understand the directional changes that follow from bringing Claude Code to a team, Anthropic recommends reading several measures together, such as DORA metrics, sprint velocity or others the team uses. The Claude Code data meant to sit beside them is contribution metrics, which Anthropic launched on January 29, 2026 and built as a complement to existing engineering key performance indicators (KPIs).